Every filing at a pharmaceutical company takes a regulatory affairs manager most of a quarter, and his colleague in clinical operations waits days for answers when a trial site raises a protocol question. Both wonder what AI could change. Anthropic's Enterprise AI Transformation Guide for Life Sciences sketches a future for each of them. For regulatory teams, it envisions submissions prepared "in weeks instead of quarters." The help would come from AI assistants that understand CFR (the US Code of Federal Regulations), ICH guidelines (from the International Council for Harmonisation) and global requirements. For clinical operations, the guide envisions protocol questions and safety signals resolved "in near real time." These outcomes belong to Anthropic's picture of how an organization could look six months on, so the two managers would treat them as goals the guide describes, not as reported results.